"— not shown on file provided" is the marker for missing information in the prospect summary template of the prospect-intake skill, part of Anthropic's Claude for Financial Advisors plugin. It fills the cell when the supplied file lacks an account's custodian or provider, statement date or holdings. The same words also replace the total across all accounts if any account's value couldn't be read, as the template's total line shows:

```markdown
**Total across all accounts:** $[X] — or "— not shown on file provided" if any account's value couldn't be read.
```